Claude Fable 5.2 (`claude-fable-5-2`) and Claude Mythos 5.2 (`claude-mythos-5-2`), both launched on November 9, 2026, come with a data retention requirement. Each model requires 30-day data retention. Neither model is available under zero data retention unless Anthropic expressly authorizes it. The condition is identical for the two models, so choosing one over the other does not change the retention period.